**Three examples of a remote browser**

"Remote" describes a filesystem relationship in the beta browser toolset of the Claude Python and TypeScript SDKs: the browser shares no filesystem with the process that runs the SDK. A browser in another container fits the description. So does one you reach at a DevTools URL, and so does one from a hosted browser service. In all three cases, the URL policy, request interception, and the `confirm` approval callable continue to run in your own process.